The new workspace for an engineering consultancy's internal proposal-writing assistant exists, with safeguards and a bucket chosen at creation under the firm's Legacy Zero Data Retention (ZDR) arrangement. The developer now wants the firm's own encryption key on it and can't find where it goes.

For Enterprise Frontier Safeguards (EFS), in beta on Claude Platform on AWS, a Legacy ZDR organization handles the key after creating the workspace. It creates and registers the key, then attaches it on the workspace's Data retention page at https://platform.claude.com/data-controls/retention. An Organization Admin does the attaching. The step is optional and permanent: a customer-managed key can't be detached, can permanently turn on Access Transparency, and turns off some features. After that, the developer moves on to checking the setup.